**Ctrl+O shows only a stub instead of Claude's thinking**

*Just started with Claude Code. When I press `Ctrl+O` to expand the thinking, I get a collapsed stub. How do I see more?*

That is the default behavior. The Boolean setting `showThinkingSummaries` defaults to `false`, and while it is `false` or unset, the Anthropic API redacts the thinking blocks, so Claude Code displays only a collapsed stub. Turn it on like this:

```json
{
  "showThinkingSummaries": true
}
```

Once it is `true`, expanding thinking with `Ctrl+O` in an interactive session shows full summaries of Claude's extended thinking. You can place the key in any settings file: User (`~/.claude/settings.json`), Project (`.claude/settings.json`), Local (`.claude/settings.local.json`), or your organization's Managed settings.